128,000 output tokens is the ceiling to apply before pointing batch workloads at Claude Opus 5.6. If those workloads now run on Claude Opus 5.5, 5, 4.8, 4.7, 4.6, Claude Sonnet 5.5, or Claude Sonnet 5, look for output limits above that number and reduce them. The figure is counted per batch request.